# Troubleshooting: a listener in the email-agent demo has not fired

**Symptom.** A listener (an event-driven TypeScript script exporting `config` and `handler`) exists in the email-agent demo from the anthropics/claude-agent-sdk-demos repository, but no notification has appeared. The checks below follow the demo's listeners design.

**Was it loaded?** `EmailSyncService`, the class that syncs mail, reads the listener files in `initialize()` with `await this.listenersManager.loadAllListeners()`. A file that the agent writes later is detected by the file watcher, after which `ListenersManager` loads it and registers it for its event.

**Has a sync happened since?** Registration does not run the handler. The trigger is the next email sync, when `syncEmails()` fetches new mail and processes each item:

```typescript
for (const email of newEmails) {
  await this.storeEmail(email);
  await this.listenersManager.checkEvent("email_received", email);
}
```

Every new email is stored in the database and then offered to the listeners whose event is `email_received`.

**Did the handler filter the email out?** Handlers do their own filtering. The example listener with `id: "boss_urgent"`, `name: "Boss Urgent Watcher"`, `enabled: true` and `event: "email_received"` has two early exits:

```typescript
if (!email.from.includes("boss@company.com")) return;

const subject = email.subject.toLowerCase();
if (!subject.includes("urgent") && !subject.includes("asap")) return;

await context.notify(`Urgent from boss: ${email.subject}`, {
  priority: "high"
});
await context.starEmail(email.messageId);
```

A message from another sender is ignored. So is a message from the boss that has "urgent" only in its body, because the keywords are looked for in the subject. Letter case in the subject does not matter, since it is lowercased first.

When both tests pass, `notify` and `starEmail` run, and the frontend receives and displays the notification.